On a spare office laptop, a public library's developer keeps a crontab that starts a Claude agent to write weekday reading suggestions. Whenever the laptop sleeps, the suggestions are skipped.

A scheduled deployment in Claude Managed Agents (beta, header `managed-agents-2026-04-01`) replaces the laptop, because it lets an agent start sessions on its own on a recurring schedule. The deployment's `schedule` holds two values. The `expression` is standard POSIX cron with five fields, `minute hour day-of-month month day-of-week`, and the finest granularity is one minute. The `timezone` is an IANA identifier. For 7:30 AM on weekdays in Los Angeles, the developer passes this argument to `client.beta.deployments.create` in the Python SDK:

```python
schedule={
    "type": "cron",
    "expression": "30 7 * * 1-5",
    "timezone": "America/Los_Angeles",
}
```

The Claude Console can generate and validate cron expressions, which helps catch swapped fields. The create response also lists the next fire times in `schedule.upcoming_runs_at`.